Suppose a client's deploy code raises `ValueError("branch is required")` in a background thread. The agent's call to the custom tool doesn't close on that account, because in Claude Managed Agents (beta) only a result ends it. The Python client has to catch the exception and report the failure text, using the call's ID in `call_id`:

```python
client.beta.sessions.events.send(
    session_id,
    events=[{
        "type": "user.custom_tool_result",
        "custom_tool_use_id": call_id,
        "content": [{"type": "text", "text": f"Deploy failed: {error}"}],
        "is_error": True,
    }],
)
```

Here `error` is the caught exception, and the flag that marks the failure is `is_error`.